**I'm modeling `source` from the Claude Enterprise effective spend limits response as a strict enum that throws on anything unexpected. What are the values?**

On each member's row from the Spend Limits API's `GET /v1/organizations/spend_limits/effective`, `source` tells you which level the member's limit resolved from. Four levels are named:

- `user`: a per-user override set for that member
- `seat_tier`: the limit for the member's seat tier
- `rbac_group`: the limit for the member's group
- `organization`: the organization-wide default

Drop the throwing behavior, though. Scope types are an open set, so your code could meet a value outside this list. Give your enum or switch a default branch that falls through on unknown values, for example by displaying the raw value and continuing to the next member.